A sales manager runs deal reviews every Monday and wants each rep's picture of who decides at an account to arrive in the same layout, so she can compare deals quickly.

When a rep asks Claude about a buying committee using the Common Room plugin from Anthropic's knowledge-work-plugins repository, the account-research skill fixes the format. The output opens with a role map table with five columns:

```
Role | Contact | Title | Engagement | Source of role
```

The Source of role column matters because the skill takes a role from the contact's Spark persona when one is present and otherwise infers it from title and activity. Two parts follow the table: Gaps, the roles the deal needs that aren't covered, and Candidates, the people who could fill them.